To trim costs from day one, the developer of a unit-conversion helper for bakeries wants to launch Claude Sonnet 5.6 at its most economical setting. Scaled recipes depend on the model getting quantities right.

The setting is effort, and there is a catch at the bottom of its range. At `low`, Claude Sonnet 5.6 uses fewer tokens but checks its work less. The recommended start for this model, described as the best combination of speed and intelligence, is `medium`. That level is the default, and it should still be set explicitly, as in the Python argument `output_config={"effort": "medium"}` on a Messages API call.

Claude Sonnet 5.6 supports all five levels: `low`, `medium`, `high`, `xhigh` and `max`. Once `medium` is in place, the developer tests the others, including `low`, on real bakery conversions.